File uploads in Claude Managed Agents became possible for Notion through the Notion CLI, which the company describes as complementary to MCP tools. Meeting its security team's strict guidelines meant that sensitive API tokens could never be handed to agents, and Notion says environment variables in vaults made that secure rollout possible.